How much a retry saves after a Claude refusal depends on how much of the refused request came from the prompt cache. Tokens that the first model read from its cache are charged at the read price on the second model; nothing beyond that portion is credited. This limit defines the scope of fallback credit, the Messages API beta redeemed through `fallback_credit_token`, which suits applications that cache long conversations or system prompts.